**Q: My team commits `.claude/settings.json`, but I want a couple of my own tweaks in Claude Code without them showing up in my pull requests. What's the clean way?**

Use `.claude/settings.local.json`. It exists for personal overrides that stay out of git, and it takes the same JSON format as `settings.json`. The file is project-only, so it has no global-scope version under `~/.claude/`.

Don't commit it. Claude Code gitignores the file when it saves a setting to it. That is the stated trigger, so if you created the file by hand and Claude Code hasn't saved anything to it yet, check that git is ignoring it before you stage your changes.